A developer at a language-learning app has two Anthropic organizations, one for experiments and one for production. She wants to try the new Amazon S3 safety data bucket in the experiments organization first and reassign it to production later.

That plan doesn't suit customer-owned storage in Enterprise Frontier Safeguards (EFS, in beta). Selecting a bucket for a workspace in the Claude Console ties the bucket to that organization. In the Admin API, the first attach request that succeeds does the same, tying the bucket, its name, its KMS key, and its IAM roles to the caller's organization. Treat the tie as permanent.

Before selecting the bucket in the Console, she should check that she is in the production organization, whose workspaces will use it. Before sending an attach request, she should confirm that her key or token belongs to that organization.